Adding a second Google Cloud project skips the Marketplace purchase and starts with enabling the services there, followed by setting up the Anthropic organization and opening the Claude Console. Those three actions are steps 2, 3 and 4 of the four-step account setup for Claude Models on Google Cloud (Anthropic managed). Step 1, which comes before them during the first setup, is subscribing in Google Cloud Marketplace.